# Design note: validating optional fields across Claude API tool definitions

Our request builder produces tool definitions for the Claude API beta Messages endpoint (POST `/v1/messages`). This note records how it separates shared options from tool-specific ones.

**Caller list.** One validator handles `allowed_callers` for `computer_20241022`, `computer_20250124`, `memory_20250818` and `text_editor_20241022`. The field is an optional array on all four, and we check each element against a closed set of strings: `"direct"`, `"code_execution_20250825"`, `"code_execution_20260120"` and `"code_execution_20260521"`.

**Common options.** Both computer use versions and the memory tool accept four further optional fields, so these share a helper too.

| Field | Accepted value |
|---|---|
| `cache_control` | ephemeral cache control object, or null |
| `defer_loading` | boolean |
| `input_examples` | array of maps |
| `strict` | boolean |

**Display fields.** These stay in the computer use builder, because the memory and text editor definitions do not have them. For `computer_20250124` the builder refuses to emit anything until it has `display_width_px` and `display_height_px`, and it fills in `type: "computer_20250124"` and `name: "computer"` itself. The `display_number` is optional and nullable on that version.

**Zero handling.** On `computer_20241022`, `display_number` is the X11 display number, such as 0 or 1, with a minimum of 0. It too may be absent or null. The builder therefore tests for "unset" explicitly, since a truthiness check would discard display 0.

Sample output from the builder:

```json
{
  "type": "computer_20250124",
  "name": "computer",
  "display_width_px": 1440,
  "display_height_px": 900,
  "display_number": null,
  "allowed_callers": ["direct"],
  "defer_loading": false,
  "strict": false
}
```